A student writing her first Zoom integration receives a request carrying a `plainToken` instead of meeting data and is unsure what to send back. This is Zoom's URL validation challenge, the event named `endpoint.url_validation`.

The Zoom plugin's webhook example in anthropics/knowledge-work-plugins answers it at the top of the handler, before the signature check runs. It hashes the token with HMAC-SHA256 using the webhook secret and returns both the original and the hex hash:

```javascript
if (req.body.event === 'endpoint.url_validation') {
  const hash = crypto
    .createHmac('sha256', process.env.ZOOM_WEBHOOK_SECRET)
    .update(req.body.payload.plainToken)
    .digest('hex');

  return res.json({
    plainToken: req.body.payload.plainToken,
    encryptedToken: hash
  });
}
```

Because the block returns, a validation request never reaches the code that verifies signatures or handles meeting events.